A customer who is blind has written to Kwame's online tea shop: the checkout got stuck partway, and one box gave no hint of what to type. Kwame has always used a mouse and cannot picture what the customer experienced.

The slash command `/sr`, part of the Accessfy Accessibility Checker – WCAG 2.2 plugin in the Claude marketplace, shows how a screen reader moves through a page, using Accessfy. Its output covers four things: announcements, Tab order, keyboard traps and unnamed fields. Running `/sr` on the checkout page speaks to both complaints. Keyboard traps are the place to look for where the customer got stuck, and unnamed fields are the place to look for the silent box. The announcements and Tab order show Kwame what is announced and the sequence that the Tab key follows.